**An audit script of mine calls the workspace rate-limit endpoint once and saves whatever comes back. Could it be missing rows?**

It could. Anthropic's Admin API, which manages an organization rather than sending messages, has two rate-limit lists: `rate_limits` for the organization and `workspaces.rate_limits` for a single workspace. Both have supported pagination since launch, so one response isn't guaranteed to contain every entry. Page them exactly as you page members, invites or API keys. In the Python SDK that means iterating over the result, because the iterator fetches further pages by itself:

```python
for entry in client.beta.organization.workspaces.rate_limits.list("wrkspc_..."):
    print(entry)

for entry in client.beta.organization.rate_limits.list(model="claude-opus-5-6"):
    print(entry)
```

Over raw HTTP, each request returns one page, so your script has to request the later pages itself.